**Everyone on my team uses AI on their own, but we don't work with it as a group. Anything on Claude Academy for a manager who wants to change that?**

Try "Building effective human-agent teams (beta)". The course describes this change as moving from single-player to multiplayer AI. It explores the benefits of making that move and teaches how to prepare your team for the shift. At 45 minutes, with 5 lessons and 1 quiz, it is a small time commitment. Keep in mind that this Claude Academy course is in beta, as its title indicates.